**Q: We bumped Anthropic's Foundry TypeScript SDK from 0.5.0 to 0.6.0 and new spans started appearing in our tracing backend. We never instrumented the SDK. What's going on?**

That comes from native OpenTelemetry tracing, which the Anthropic Foundry SDK for TypeScript added to its client in version 0.6.0 (2026-10-14). If your app registers a global tracer provider, the OpenTelemetry object that produces spans, the SDK creates spans with it once you upgrade. Those spans are exported together with the rest of your app's traces, which explains what you are seeing. Requests also get trace context headers from the global propagator. To switch the tracing off, pass `openTelemetry: false` to the client or set `ANTHROPIC_OPEN_TELEMETRY=false`.